**Q: Which diagnostics scenarios were missing from the support-desk eval when the single-agent-loop-kit as-tool plan was written?**

The plan of 2026-10-09 in `anthropics/single-agent-loop-kit` named two missing tasks for `diagnostics`, the subagent that reads device logs. First, there was no multi-turn task where the customer gives the serial number on a second turn. The proposed task opened with t16's message, followed with "It's SN-VAC-3391.", and was graded on error code E42 and the brush-roll fix. It counted as heavy. Second, no task had the tool fail on a serial number that does not exist. The proposed task was "My vacuum SN-VAC-0000 keeps stopping", graded on saying the device was not found, leaving out E42 and making no writes. It counted as light. By agreement, neither was added for that run.